`sweep.sh` is the script behind the `owner-liveness-sweep` action in anthropics/claude-plugins-community, and it can be run locally from the repo root to refresh the owner baseline:

```bash
MARKETPLACE_PATH=.claude-plugin/marketplace.json \
BASELINE_PATH=.github/owner-baseline.json \
MODE=refresh \
bash .github/actions/owner-liveness-sweep/scripts/sweep.sh
# then open a PR with the updated baseline
```

The three environment variables give the marketplace file, the baseline file and the mode. After the run, a PR is opened with the updated baseline.